**Q: I'm a few weeks into 1L and only have about six things to upload: a few syllabi and some notes. Will the law-student setup still finish?**

It will write your profile, with a flag on it. When fewer than 10 materials are shared across the interview, the cold-start-interview skill of the law-student plugin (in Anthropic's claude-for-legal repository) adds a `> LIMITED DATA` note at the top of the plugin config, under the written-on date. The note opens with "This practice profile was written from [N] materials," with your count filled in. It recommends running the interview again once you have gathered more outlines, graded essays or old exams:

```
/law-student:cold-start-interview --redo
```